A claims-estimating tool for an auto body chain splits each repair quote among several threads in one Claude Managed Agents session: parts, labor and paint. Shop managers want a total cost per quote, and the developer wants to see which thread is the expensive one. Her first version adds up the thread figures and calls the result the total.

Managed Agents keeps the two views in different places. Each thread's own `usage` carries that thread's `list_cost` and `active_seconds`, which suits the comparison between parts, labor and paint. The session-wide totals live on the session object's `usage` field, and the same totals appear in the `session.usage` event.

For the manager's number, she should read the session figure, which is the authoritative one. Per-thread costs do not sum to it, so her addition should be replaced with a direct read of the session's `usage`.